**Q: I'm writing queries for TRES org settings. Are there fields I can't request by name alone?**

Five fields return objects or lists rather than scalars, so a query must include their sub-fields. The tres-settings-management skill in the TRES Finance plugin for Claude Code lists them:

- `peggedStableCoinsToFiat` (`assetName`, `currency`): stablecoins treated as equivalent to fiat.
- `pricingApiSourcePerAsset` (`assetName`, `pricingApiSource`): custom pricing source per asset.
- `netsuiteCurrencySymbolToInternalId` (`currency`, `internalId`): NetSuite currency mapping.
- `simpleMatchingStrategies` (`beforeRange`, `afterRange`): reconciliation time windows.
- `proofOfFunds` (`organizationName`): proof of funds client config.

Reading the pegged stablecoins, for instance, looks like this:

```graphql
query {
  admin {
    orgName
    organizationSettings {
      peggedStableCoinsToFiat {
        assetName
        currency
      }
    }
  }
}
```